**Q: My team signed up for Claude Platform on AWS. Since it's AWS, I figure I just use the Bedrock package in our Java service?**

Claude Platform on AWS has its own artifact in the Anthropic Java SDK, separate from the Amazon Bedrock one. Add `com.anthropic:anthropic-java-aws` alongside `anthropic-java`, keeping the versions equal, and use the `AwsBackend` class. This backend is available in beta.

There are two ways to create it: `AwsBackend.builder()` and `AwsBackend.fromEnv()`. With `fromEnv()`, the SDK reads the `ANTHROPIC_AWS_WORKSPACE_ID` environment variable and the AWS default region/credential chain. Pass the result to the client builder through `.backend()`:

```java
AnthropicClient client = AnthropicOkHttpClient.builder()
    .backend(AwsBackend.fromEnv())
    .build();
```